Hard deletion and user deletion produce different results in the Compliance API for Claude Enterprise. Hard deletion happens through the Compliance API itself or once the organization's retention window expires, and it leaves the chat unretrievable. User deletion happens when someone deletes a chat in claude.ai. That chat is still listed, with `deleted_at` populated and an empty `name`, and its messages are returned without their content. Absent deletion, chat, file and project content lasts as long as the organization's retention policy allows.